`type: "file"` marks a file frame, the Inference hooks request about a member's upload (Claude Enterprise only, with file checks in beta). Unlike a prompt frame, it contains a `file` object and has neither `messages` nor `model`. Its `session_id` repeats the conversation identifier that the app sent, or is `null` when no session exists. That value doesn't prove the conversation is real or owned by the uploading member, so it shouldn't drive a rule.